To save tokens, the developer of a gym's class-booking bot sends back only the final screenshot after Claude asks to click a date, type a name and capture the page. The next Claude API request is rejected.

When an application handles calls from the browser use tool (`browser_toolset_20260801`) itself, every call must be answered. The application runs the calls in the order Claude gave them, then returns one `tool_result` per call in the next `user` message. Three calls mean three results, and each result echoes `"toolset_name": "browser"`.

In Python and TypeScript, the SDK's browser toolset class (beta), which the tool runner can drive, is the recommended start instead of this manual handling. The tool runs on Claude Opus 4.8 and later, Sonnet 5 and later, Haiku 5.5, and Fable and Mythos models, but not in Managed Agents.